Every few weeks someone at a drone-survey startup pastes a fresh secret into the pipeline that updates which field offices may reach Claude. The developer wants the pipeline to hold no permanent secret.

In a Claude Console organization, an automated job that calls the IP allowlist Admin API (beta, header `admin-ip-allowlist-2026-10-22`) can use a short-lived token through WIF instead of a stored key. The condition is that the job's platform has an identity provider. The guide titled "Manage WIF with the Admin API" covers the setup. Console organizations replace the list with an access token, and the SDK reads a token from `ANTHROPIC_AUTH_TOKEN`. If `ANTHROPIC_API_KEY` is also set, the SDK sends the key, so unset it.

Cleanup follows. Keys that are still needed go in a secrets manager, and unused ones get deleted. That includes Console Admin API keys created before the team began using this API.